**Editor's corrections to a draft newsletter about Claude Platform in autumn 2025**

Each quoted sentence below comes from an example draft and contains an error. The correction follows it.

*"The Claude rebrand meant new environment variables and a new SDK."* Strike this. The consolidation of September 16, 2025 updated naming and URLs across the platform and documentation. API endpoints, headers, environment variables and SDKs stayed as they were, and existing integrations needed no changes.

*"Support articles remain under the Anthropic Help Center name."* The site was renamed on September 16, 2025. The Anthropic Help Center at support.anthropic.com became the Claude Help Center at support.claude.com.

*"Global endpoint pricing changed what Claude API customers pay."* The scope is wrong. That pricing, introduced on September 29, 2025, was for Amazon Bedrock and Vertex AI, and Claude API pricing was left unaffected.

*"Claude Sonnet 3.5 and Claude Sonnet 3.7 were both retired on October 28."* The date is shared but the events differ. October 28, 2025 was the retirement of the Claude Sonnet 3.5 models, after which every request to them returned an error. For Claude Sonnet 3.7, what happened that day was the announcement of its deprecation. Readers whose calls broke in late October should look for a Sonnet 3.5 model name, since the rebrand did not touch developer interfaces.

*"Bedrock customers must add a beta header for search result content blocks."* Reverse it. From November 21, 2025, search result content blocks were available on Amazon Bedrock with no beta header required.